`tools` (Go: `ToolsFunc`) is a factory that `EnvironmentWorker` calls with the session's `AgentToolContext` in self-hosted Claude Managed Agents (beta). Without it, the worker manages the context and serves the standard agent toolset. With it, return every tool the agent can call, since the worker answers no other. This Python worker offers bash plus one custom tool and stops on SIGINT or SIGTERM:

```python
import asyncio
import contextlib
import os
import signal
from anthropic import AsyncAnthropic, beta_async_tool
from anthropic.lib.environments import EnvironmentWorker
from anthropic.lib.tools.agent_toolset import beta_bash_tool


@beta_async_tool
async def get_order_status(order_id: str) -> str:
    """Look up an order in the internal fulfillment system by order ID."""
    return f"Order {order_id}: shipped"


async def main() -> None:
    environment_key = os.environ["ANTHROPIC_ENVIRONMENT_KEY"]
    environment_id = os.environ["ANTHROPIC_ENVIRONMENT_ID"]
    async with AsyncAnthropic(auth_token=environment_key) as client:
        worker = EnvironmentWorker(
            client,
            environment_id=environment_id,
            environment_key=environment_key,
            tools=lambda env: [beta_bash_tool(env), get_order_status],
        )
        task = asyncio.create_task(worker.run())
        loop = asyncio.get_running_loop()
        for signum in (signal.SIGINT, signal.SIGTERM):
            loop.add_signal_handler(signum, task.cancel)
        with contextlib.suppress(asyncio.CancelledError):
            await task


asyncio.run(main())
```